A plant owner at a small metal fabrication shop wants to ask Claude about the data in her factory's planning system, but she worries that a chat assistant might change an order or a stock figure by mistake. Her company runs on MRPeasy, a manufacturing ERP, and the MRPeasy plugin in the Claude plugin marketplace fits her concern. The plugin gives read-only access to a user's MRPeasy account, so it reads the account's data without write access. The connection runs through MRPeasy's MCP server. To set it up, she opens the MRPeasy listing at claude.com/marketplace/plugins/mrpeasy, chooses "Add to Claude", and signs in with her MRPeasy account.